# unsplash-chatbot: an image search bot for Zoom Team Chat

The Zoom plugin in Anthropic's knowledge-work-plugins repository includes a reference on Zoom Team Chat sample applications. One of them, unsplash-chatbot (github.com/zoom/unsplash-chatbot), is an image search bot built on the third-party Unsplash API. It searches for and displays images, persists data in a database (SQLite/PostgreSQL) and stores user preferences. The reference recommends it for learning external API integration patterns.

## Data model

Two tables hold the bot's data. Each row in `users` has a unique Zoom user ID and a text field for preferences. Each row in `searches` records one query, links back to its user through a foreign key, and gets the current time by default.

```sql
CREATE TABLE users (
  id INTEGER PRIMARY KEY,
  zoom_user_id TEXT UNIQUE,
  preferences TEXT
);

CREATE TABLE searches (
  id INTEGER PRIMARY KEY,
  user_id INTEGER,
  query TEXT,
  timestamp DATETIME DEFAULT CURRENT_TIMESTAMP,
  FOREIGN KEY (user_id) REFERENCES users(id)
);
```

## Showing a result

An image reaches the chat as an item of `"type": "attachments"` inside `content.body`, under the heading "Image Results" in `content.head.text`. The item's `img_url` comes from `imageData.urls.regular` and its `resource_url` from `imageData.links.html`. A nested `information` object carries the caption: `title.text` is `imageData.description`, and `description.text` is the credit line `Photo by ${imageData.user.name}`.

## Practices it demonstrates

The reference credits this sample with four best practices:

1. API rate limiting handling
2. Error handling for external APIs
3. Database connection pooling
4. User data privacy